Some finance tasks take several steps, such as reconciling payouts with accounting records or working out why revenue changed. For work of this kind spanning Stripe, QuickBooks, PayPal, Xero, Chargebee and Braintree, the Windsor.ai for Finance plugin for Claude includes a finance analyst named `finance-analyst`.